Some API keys on Claude Platform are confined to a single workspace, while others can operate in several. The Claude Admin API shows which is which on every key it returns. Seeing `{"type": "organization"}` means the key is organization-scoped and usable across several workspaces. Seeing `{"type": "workspace", "workspace_id": "wrkspc_..."}` means it is tied to the one workspace identified there. These objects are the values of the key's `scope` field.